A logistics analyst has a script that checks three news sites in a fixed order for port disruptions. When a story points somewhere unexpected, such as a labor dispute covered elsewhere, the script cannot follow it, and she finishes the digging by hand.

The Claude Agent SDK fits this job. It lets developers build agents that explore external systems autonomously, with no predefined workflow. A traditional automation runs the same steps every time. A research agent changes its strategy as results arrive: it follows promising leads, synthesizes sources that conflict and judges when it has enough information to answer.

In Python, she installs `claude-agent-sdk`, writes her question as the `prompt` of the `query()` function, and passes `ClaudeAgentOptions(model="claude-opus-5-5", allowed_tools=["WebSearch"], setting_sources=[])` as `options`. `WebSearch` is the SDK's built-in web search tool, and the agent chooses its own searches.